Yuki writes long, multi-paragraph prompts, so she changed Enter in Claude Code to insert a line break instead of sending. She now worries that she has lost the ability to open a row in the agent panel below the prompt, since that also uses Enter.

Her change lives in the `Chat` keybinding context, which covers the main chat input area. While a footer item is selected, `Enter` opens that item even when `Enter` in `Chat` is rebound to `chat:newline`, as hers is, or to `chat:queueSubmit`. The `Footer` context binds Enter to `footer:openSelected` by default, so she needs no extra configuration.

Selecting a footer item doesn't disable the rest of her chat shortcuts. `Chat` bindings on keys that the `Footer` context doesn't bind keep working. With an agent row selected, Yuki can still press `Shift+Tab` to run `chat:cycleMode`.